A busy executive at a medical device company reads only the first few lines of any document. Her lawyer worries that she will see a favorable color rating and treat it as clearance.

The memo produced by the `fto-triage` skill, in the ip-legal plugin of Anthropic's claude-for-legal repository, places a disclaimer ahead of the rating. It opens with "This is not a freedom-to-operate opinion." It then says that a formal freedom-to-operate (FTO) opinion requires a comprehensive search, full claim construction and element-by-element infringement analysis by registered patent counsel. It states that patent infringement is strict liability and that willful infringement triples damages. A "no obvious blocking patents" result means the triage didn't find one; it does not mean the product is clear.

The rating follows the disclaimer, with a one-sentence reason:

```markdown
**Triage result:** [GREEN / YELLOW / RED — one sentence why]
```